The tool form in the MCP Inspector, the Python MCP SDK's browser-based tester for MCP (Model Context Protocol) servers, appears when a developer selects a specific tool. In version 1 it shows up in the right panel. The developer enters the tool's inputs there and runs the tool, and the inspector then displays the results, including the success status and any data the tool returned.